**`created_at[gte]` and `created_at[lte]`**

These two optional query parameters of List Memory Versions (Claude API, beta) filter a memory store's version history by time. `created_at[gte]` returns versions created at or after the given moment, and `created_at[lte]` returns versions created at or before it. Each takes a date-time value and each is inclusive.

```bash
curl -g "https://api.anthropic.com/v1/memory_stores/$MEMORY_STORE_ID/memory_versions?created_at[gte]=2026-03-15T10:00:00Z" \
    -H 'anthropic-version: 2026-10-21' \
    -H 'anthropic-beta: agent-memory-2026-07-22' \
    -H "Authorization: Bearer $ANTHROPIC_API_KEY"
```